**I have a report on disk and want its token total before asking Claude to summarize it. What's the Python?**

Read the PDF in binary mode, base64-encode it, and place the string in a `document` content block next to your text prompt. Then call `client.messages.count_tokens`, the Python SDK method for the Claude token counting endpoint:

```python
import base64
import anthropic

client = anthropic.Anthropic()

with open("/path/to/document.pdf", "rb") as pdf_file:
    pdf_base64 = base64.standard_b64encode(pdf_file.read()).decode("utf-8")

response = client.messages.count_tokens(
    model="claude-opus-5-6",
    messages=[
        {
            "role": "user",
            "content": [
                {
                    "type": "document",
                    "source": {
                        "type": "base64",
                        "media_type": "application/pdf",
                        "data": pdf_base64,
                    },
                },
                {"type": "text", "text": "Please summarize this document."},
            ],
        }
    ],
)

print(response.json())
```

The response gives an estimated `input_tokens` total for the message. Base64 is required here, since this endpoint doesn't support `url` or `file` document sources, and the Messages API's PDF requirements still apply.